Reading the plan behind his generated test inputs, Gareth, who builds a booking assistant for a hotel chain, spots a wrong assumption: it treats guest messages as formal letters. He wants to correct the plan and have the next test case follow his version. In the Claude Cookbook notebook "Generate synthetic test data for your prompt template" (Python SDK, `claude-sonnet-5-5`), `get_test_data(prompt_template, examples, custom_planning=None)` takes an edited plan as its third argument. Normally the prompt asks Claude to write its own `<planning>`. When `custom_planning` is given, the helper appends it to the user turn:

```python
if custom_planning:
    synth_eval_prompt_ready += (
        "\n\nUse exactly this plan instead of writing your own <planning>:\n"
        + custom_planning
        + "\n\nThen output the <variables> block."
    )
```

The helper adds no tags, so Gareth's string must already include its own `<planning></planning>` tags.